**Questions from Claude subscribers about Claude Code login errors**

*I pay for Claude Max and logged in, yet Claude Code answers `API Error: 403 Request not allowed`. What should I look at?*

Go to claude.ai/settings and verify that the subscription is active. The same check applies to Pro and Ultra subscribers. If you work behind a corporate proxy, inspect your proxy setup as well, because proxies of that kind can interfere with API requests.

*My subscription is active, so why does Claude Code say "This organization has been disabled"?*

The message describes the credential that Claude Code sent, which may not be your subscription login. The API rejected the request because that credential belongs to a disabled organization. It can be an API key that takes the place of the subscription login, and the fix is to locate it and replace it.

*Everything worked in my last session. Why am I being asked to log in now?*

Your OAuth token, the credential created at sign-in, may have expired. Type this at the Claude Code prompt to authenticate again:

```text
/login
```

*The login prompt comes back often. Could something on my computer be wrong?*

It could be the time. Validating a token depends on correct timestamps, so when the prompt is frequent, confirm that your system clock is accurate.